The internal decision deadline is one of three dates tracked by the cease-desist skill in Anthropic's claude-for-legal ip-legal plugin when it triages an incoming cease-and-desist letter. The skill says this deadline is typically the sender's stated deadline minus enough time to draft, review and approve a response. It is the recipient's own date, distinct from both the sender's date and any legal deadlines. The skill instructs Claude to flag it on the calendar.